To match Anthropic's sample calls to the Claude API's beta endpoint `GET /v1/memory_stores/{memory_store_id}`, which returns a Claude Managed Agents memory store (a workspace-scoped container for agent memories), a request carries two `anthropic-` headers together. The version header is set to `2026-10-21`. The beta header is set to `agent-memory-2026-07-22`. In curl they look like this:

```bash
-H 'anthropic-version: 2026-10-21' \
-H 'anthropic-beta: agent-memory-2026-07-22'
```